**I define my subagents inline through the `agents` option. I assumed I could register skills the same way in code, but I can't find the method. What's it called?**

There isn't one. The Claude Agent SDK offers no programmatic API for registering Agent Skills, in Python or TypeScript. Subagents can be declared in the `agents` option, but skills work differently: you have to create them as files on disk. Write a `SKILL.md` file in its own directory, for example `.claude/skills/<name>/SKILL.md`, and the SDK discovers it through its filesystem setting sources. The `skills` option on `query()` can look like a registration hook, but it only controls which of the discovered skills Claude can invoke in the main conversation. It doesn't define new ones.